**Browsing prompts with a forward slash**

A user running the example client from the Claude Academy course "Claude with Amazon Bedrock" can see which prompts the Model Context Protocol (MCP) server offers by typing a forward slash. Each available prompt shows up as a command. Someone who wants a document's contents rewritten as Markdown picks the matching entry and is then offered the available documents to choose from. In this example client, that entry is listed as "/format".